Model objects from the Claude Models API expose every field as a typed attribute in the Anthropic Python SDK, and `capabilities` is no exception. Fields are read with dots; bracket access, as with a dictionary, raises `TypeError`. Nested entries are not always filled in. Some, such as `context_management.compact_20260112`, can be `None`, so code should test them before going further.

```python
m = client.models.retrieve("claude-opus-4-8")
if caps := m.capabilities:
    caps.context_management.supported                   # attribute access
    entry = caps.context_management.compact_20260112    # can be None
```